**Do I have to critique every design draft myself?**

*I assumed the only way to improve a flyer from Claude was to spot each flaw and send it back. Gets tedious.*

You can hand part of that job to Claude in the original prompt. State your standards, then tell Claude to grade its own work against them and keep iterating until the designs meet them. The example prompt in Claude Academy's "Create brand assets" use case ends this way:

> "Make sure no elements overlap or run off the page. Evaluate and grade your work to make sure all these standards are met. If there is room for improvement in your designs, iterate until you've reached success."

Put the standards, such as typography, colors and spacing, earlier in the same prompt.